**Why would workspace trust matter for `/goal`? I thought it was just a slash command, nothing to do with hooks.**

The command is built on hooks. In Claude Code, `/goal` wraps a session-scoped, prompt-based Stop hook, which fires when Claude finishes a turn and has a model judge whether your completion condition holds. Because that evaluator belongs to the hooks system, Claude Code offers `/goal` under the same workspace trust rule that governs hooks defined in settings files. If `/goal` isn't available in a project, check workspace trust as you would for those hooks. Two settings can also block it: `disableAllHooks` being `true` after settings precedence applies, and `allowManagedHooksOnly` in managed settings.